**Q: An older service of ours sends the `files-api-2025-04-14` header and often gets no `expires_at` back from Claude's Files API. Our newer Python code shows `None`. Why the mismatch?**

The two request styles report "no expiry" differently. With `client.files` and no beta header (Anthropic Python SDK 0.124.0 or later), `expires_at` is `None` for a file that has no expiry. Requests that send the `files-api-2025-04-14` beta header get `expires_at` back only when an expiry is set, which you do at upload with `expires_in_seconds`.

Use `client.files` without the header, since the Files API is out of beta:

```python
import anthropic
from pathlib import Path

client = anthropic.Anthropic()
uploaded = client.files.upload(file=Path("report.pdf"))
print(uploaded.expires_at)  # None
```